Repeated turn-scoped system messages do not accumulate input cost in a Claude Fable 5.1 loop. These are `role: "system"` entries carrying `clear_at: "next_user_message"`, available in beta under the header `mid-conversation-system-clear-at-2026-08-21`. A loop that appends the same reminder every turn keeps all the copies in its `messages` array. The Claude API clears each one when a later user message exists, and a cleared copy is hidden from the model and costs no input tokens. Claude Fable 5.1 reads just the newest copy.